**Q: Checking my understanding of Claude Managed Agents for Amazon Bedrock: when an agent runs a tool, that happens inside our own AWS account, and each session gets its own container. Is that right?**

A: That is right on both counts. In Claude Managed Agents for Amazon Bedrock, agent tools run in AgentCore Runtime sandboxes located in the customer's own AWS account, with one container per session. AgentCore Runtime is one of the AWS primitives that the service inherits, which lets teams add agents to their existing workflows. AWS operates the service itself, which Anthropic announced as a public preview.